**Q: How many skills come with the Invoices & Payments for GoHighLevel plugin, and what are they called?**

The MakeBox plugin Invoices & Payments for GoHighLevel, listed in the Claude plugin marketplace, includes eight skills, each covering one kind of task:

- `check-unpaid-invoices`
- `more-gohighlevel-tools`
- `record-payment`
- `remind-about-invoices`
- `review-payments`
- `send-invoice`
- `set-recurring-invoices`
- `void-invoice`

Seven of the eight deal with invoices or payments: finding unpaid invoices, recording outside payments, sending reminders, reviewing incoming money, sending an invoice, managing recurring invoices and voiding an invoice. The exception is `more-gohighlevel-tools`, which reads or changes the other parts of GoHighLevel.